**Q: What operations does the Claude API beta give me for managing the resources on a session?**

The beta Sessions Resources API in the Claude API has five endpoints, and all of them sit under the base path `/v1/sessions/{session_id}/resources`. They let you add a session resource, list the session's resources, get one resource, update one resource and delete one resource.

```
POST   /v1/sessions/{session_id}/resources                 Add Session Resource
GET    /v1/sessions/{session_id}/resources                 List Session Resources
GET    /v1/sessions/{session_id}/resources/{resource_id}   Get Session Resource
POST   /v1/sessions/{session_id}/resources/{resource_id}   Update Session Resource
DELETE /v1/sessions/{session_id}/resources/{resource_id}   Delete Session Resource
```

Add and list use the base path itself, which contains only the `session_id` placeholder. Get, update and delete act on a single resource, so their path ends with an extra `{resource_id}` segment.